A rejected change can reveal what a successful read doesn't. In the Claude Tag API (beta, Claude Enterprise only), a Slack conversation may be listed, have an ID and be readable, with a Slack ID formed just like a channel's, and still not be an ordinary channel. No field gives it away, but the error message on the refused change does: the conversation is a group direct message, which Claude's use there set up like a channel.